**Slack connector: plans and prerequisite**

The Slack connector is the claude.ai feature that lets Claude search a Slack workspace's channels, direct messages, and files when answering questions. It is available on Team and Enterprise plans. It also has one prerequisite on the Slack side: the Claude app in Slack has to be installed in the workspace before the connector is enabled. A Slack admin is the person who adds that app.